A data engineer keeps patching three bugs in extracted clinical records: invented dates, identifiers that match nothing real, and diagnoses that no clinician wrote. He suspects they are one problem.

The failure-modes file of clinical-note-extract, a skill in Anthropic's anthropics/healthcare repository, agrees. It says required-field fabrication (filling a required field the note lacks), fabricated terminology codes (well-formed identifiers that do not exist or map to the wrong concept) and parametric-knowledge leakage (applying clinical knowledge beyond the note) share a root cause: "the model prefers a confident answer over an honest null."

The file prescribes the same guard in each case. Make `null` the default, and make any positive value carry proof, either a span quoted from the note or a validated code. In the skill, this takes the form of Rule 2 (null by default), Rule 3 (extract, don't know) and Rule 4 (never emit a code).